Three teams at a seed catalogue publisher are about to share one sign-in rule for their Claude API jobs. The plant-description job has never said where it works, and an older script beside it simply says `default`.

Both need attention under Workload Identity Federation (WIF), which exchanges an identity provider's JWT for a short-lived token scoped to a workspace. While a federation rule has one enabled workspace, the value can be omitted and the server selects that workspace. A rule enabled for all workspaces, or for more than one, requires the caller to name one, either in the `workspace_id` field of `POST /v1/oauth/token` or, for the Anthropic SDK, in a variable:

```bash
export ANTHROPIC_WORKSPACE_ID="wrkspc_..."
```

The literal `default` still selects the organization's Default Workspace, but that form is deprecated. The older script should switch to that workspace's `wrkspc_...` ID.